Before adding an email plugin to Claude, a law office administrator wants to see which of its operations deal with writing and sending, since attorneys often revise a message several times and occasionally regret sending one.

The Superhuman Mail plugin for Claude lists 24 tools on its marketplace page. Seven of them concern drafts and sending:

```
create_or_update_draft
get_draft
list_drafts
discard_draft
send_draft
get_draft_send_status
undo_send
```

The names separate working on a draft from sending it: `create_or_update_draft`, `get_draft`, `list_drafts` and `discard_draft` deal with drafts, while `send_draft`, `get_draft_send_status` and `undo_send` deal with sending. The presence of `undo_send` speaks to her second concern. The listing also names drafting replies and sending email among the things users can do from Claude with Gmail and Outlook.